**Successful Delete Invite response**

Delete Invite, the Claude API's beta organization endpoint for deleting a pending invite, answers a successful call with HTTP 200 and a JSON body like this one:

```json
{
  "id": "invite_015gWxCN9Hfg2QhZwTK7Mdeu",
  "invite_id": "invite_015gWxCN9Hfg2QhZwTK7Mdeu",
  "type": "invite_deleted"
}
```

The body repeats the invite's ID in `invite_id` and in the deprecated `id` field, and `type` is always `"invite_deleted"`.